**Who confirms and who executes a paused custom tool in Claude Managed Agents**

A custom tool call that pauses for approval involves two parties when a Python app uses `client.beta.sessions.events.tool_runner`, the beta session tool runner. Execution belongs to the runner, and your loop should not run the tool itself. Confirmation belongs to your loop, since the runner never sends it. In practice, the condition matching `evaluated_permission == "ask"` gains one more event type, `agent.custom_tool_use`.

```python
ASK_TYPES = ("agent.tool_use", "agent.mcp_tool_use", "agent.custom_tool_use")

if event.type in ASK_TYPES and event.evaluated_permission == "ask":
    ...  # send user.tool_confirmation; don't run the tool here
```